The outer loop in the 4D Framework for AI Fluency consists of Delegation and Diligence. Its role is to guide bigger decisions about when and how to use AI. Delegation means deciding what AI handles and what stays with you, while Diligence means owning the final result fully. Claude Academy's AI Fluency for Builders course sets it apart from the inner loop of Description and Discernment, which guides daily AI interactions.